Sana from Workday is a plugin listed in the Claude marketplace. It lets people use Sana in Claude to get answers and take action in Workday without switching tools. The listing attaches a condition to this: the plugin's capabilities depend on the organization's entitlements and configuration, so what a person can do with it is set by how their own organization is entitled and configured.